**I review buyout models for our deal team. What mistakes particular to an LBO does Anthropic's audit-xls skill go hunting for?**

The audit-xls skill, part of the earnings-reviewer plugin in anthropics/financial-services, names five bugs specific to leveraged buyout (LBO) models, checked during its whole-workbook model scope. Two concern debt: paydown that doesn't match the cash sweep mechanics, and PIK (payment-in-kind) interest that isn't accruing to principal. Another is management rollover that isn't reflected in returns. The skill also lists an exit multiple applied to the wrong EBITDA, LTM (last twelve months) versus NTM (next twelve months). The fifth is fees or expenses that haven't been deducted from Day 1 equity.